**Telling which SDK a piece of Python tool code uses**

Before reusing a decorated tool function found elsewhere, look at its imports, because two similar decorators define tool inputs in different ways. A line such as `from mcp.server.fastmcp import FastMCP` (a version 1 import) points to the MCP Python SDK, where the schema is derived from the function signature by `@mcp.tool`. Code importing the Claude Agent SDK supplies the schema explicitly through `input_schema`, and its decorator is `@tool`.